Whether the model supports system messages in mid-conversation decides how a Claude API harness delivers a late instruction, such as a request for shorter answers, without touching the cached system prompt. With support, the harness appends `{"role": "system", ...}` to `messages[]`, and the model reads it with operator authority instead of as something the user wrote. Without support, the harness falls back to placing the instruction in the user turn as a `<system-reminder>` text block.